Turning an argument into a summary, or several paragraphs into one sentence, counts as a scaffolding failure when the standard requires the original form. So does handing below-level students an easier text, passage or prompt, which removes grade-level engagement. Three further mistakes are explaining what a text is about before students read it, supplying an organizer already filled in except for the final answer, and offering sentence starters that answer the task. Rule R4 in the English language arts reference of Anthropic's `k12-lesson-differentiation` skill names all five.